Priya is testing an AI application against a partner's travel server. The form that her team generated refuses to submit until the user fills in their interests, although the partner insists that the field can stay empty. Her team's code treats any field without an explicit `false` as mandatory.

The partner is right. In the Model Context Protocol (MCP), a prompt is a reusable template, and its arguments are optional unless `required` is `true`. An argument that omits the field is optional too.

```json
"arguments": [
  { "name": "destination", "description": "City to visit", "required": true },
  { "name": "travelers", "description": "Number of travelers", "required": false },
  { "name": "interests", "description": "Comma-separated list of interests" }
]
```

Of these three arguments from a `prompts/list` definition, only `destination` is mandatory. `travelers` is optional by an explicit `false`, and `interests` is optional by omission. The fix is to demand a value only when `required` is `true`.